While building on Anthropic's anthropics/commerce-agents repository, a developer asks the merchant agent for this month's sales beside last month's and wonders why only one of the two appears in the metrics display. The `performance-insights` skill explains the limit. Series that came back under different names can both go in `present_metrics`, the tool that shows figures to the operator. Series that differ only by period share a name, and only the last one read can be shown. The skill therefore tells the agent to query the current period last, present it, and give the comparable's figures in the text with their period. In the developer's test, the expected sequence is last month's sales query, then this month's, with this month displayed and last month's figures written out and labeled in the reply.